**I've read that the next-steps decision tree at the end of `/legal-clinic:client-intake` has five standard branches, but that Claude is supposed to adapt them to the case. Correct?**

That's correct. The client-intake skill in Anthropic's claude-for-legal legal-clinic plugin closes its output with a decision tree of next-step options for the lawyer to choose from. Its five default branches are draft the X, escalate, get more facts, watch and wait, and something else.

The skill describes these defaults as "a starting point, not a lock-in" and tells Claude to customize the options to what the skill just produced. The branches at the end of a given intake should therefore fit that intake's summary and need not repeat the five defaults word for word. Whatever the branches say, the lawyer picks among them.